**Q: I'm new to the Claude Compliance API. I paged through all of user_preferences and got far fewer people than our Enterprise org has. How do I see everyone?**

Add `include_unset=true` to the query. By default, the beta endpoint lists only members who have at least one of its two values set, namely the "Instructions for Claude" text or the Cowork "Global instructions" text. The `include_unset` parameter defaults to false. With it set to true, every current member appears, and each value a member hasn't set is `null`:

```
GET /v1/compliance/organizations/{org_uuid}/user_preferences?include_unset=true
```

A member who set only one of the two values is listed in either mode.